Halfway through cleaning a month of sensor readings, an agent at a greenhouse automation company starts overwriting the wrong files. The developer wants to halt it and keep the intermediate results that it wrote inside its sandbox.

On a self-hosted Claude Managed Agents server, pausing the agent interrupts its running sessions and refuses new work. It also ends the sandboxes of those sessions, including idle ones. Whether the results survive depends on storage. A session with no `/workspace` volume keeps its files only in the sandbox, so they are lost when the sandbox ends. Unpausing doesn't restore processes, logs, or any files outside a `/workspace` volume.

If the files matter and there is time, the developer copies them from the running container or pod first, with a tool such as `tar` that doesn't follow symbolic links, and then pauses the agent.